API versions are part of how the Claude API is published: the API is versioned, and each version has a migration guide. The versioning page at `https://platform.claude.com/docs/en/api/versioning.md` serves as the index, giving the URL of the migration guide for every version. A developer reads that page first, finds the version of interest, and then opens the guide that it links.